**Path rules for a relative plugin source**

A relative plugin source, the path string that a plugin entry in a Claude Code `marketplace.json` gives as its `source`, has two character restrictions. First, a path that contains `..` fails validation. Second, on macOS and Linux, Claude Code refuses an entry path that has a backslash anywhere after the leading `./`. Forward slashes are the way to separate directories:

```json
{ "name": "formatter", "source": "./plugins/formatter" }
```